**Q: Is dynamic filtering in Claude's web search basically the same idea as programmatic tool calling, just applied to search?**

A: That is a fair description of its origin. When Anthropic announced dynamic filtering on February 17, 2026, it said it had previously found the technique, filtering results with code before they enter the context window, to be effective across other agentic workflows. It had added code execution (a sandbox for running code during a conversation) and programmatic tool calling (running multi-tool workflows in code) to its API to support the approach natively. Dynamic filtering brought those same techniques to the web search and web fetch tools.